**Decision guide: Activity Feed or results endpoint for Security posture data**

Security posture, a page in claude.ai Organization settings, rates an organization's Claude settings against Anthropic's recommended controls. People can also attest on it, meaning that they record how the organization stands on a control. The Compliance API offers two ways to read this data for eligible Claude Enterprise organizations, and the question you are asking decides which one fits.

| Your question | Read from | Scope (either one) |
| --- | --- | --- |
| What changed, when, and who changed it? | Activity Feed | `read:compliance_activities` or `read:org_audit` |
| What is this control's result right now? | Security posture results endpoint | `read:compliance_org_data` or `read:org_audit` |

Choose the Activity Feed for a timeline. It holds an activity for each time a person attests to a control, alters an attestation, or clears one. Attestations that end automatically appear there only in some cases.

Choose the results endpoint for a snapshot, and for reporting across the organizations under your parent organization. A call covers a single organization and describes the moment of the request. It carries no history, so a report on four organizations takes four calls, and a question about last month's changes belongs to the feed.

A tool that needs both views needs scopes for both. `read:org_audit` satisfies each one. Otherwise, `read:compliance_activities` opens the feed and `read:compliance_org_data` opens the endpoint.

Expect the views to differ at times. The endpoint's response omits some controls and some attestations, so the Security posture page, the endpoint, and the feed do not always agree.